The `find-discussions` command of the partner-built Slack plugin, found in Anthropic's knowledge-work-plugins repository, sets a format for reporting the Slack discussions it turns up on a topic. Claude is told to organize the results by relevance. Every discussion found is shown with four details: the name of the channel, the person who started it, a brief summary of the conversation, and the date.